**Our team is looking at Ambiguous. Do the AI agents sit in some separate tool with their own copy of things, or are they working where we work?**

They work where you work. Ambiguous, a plugin in the Claude marketplace that describes itself as a workspace for human-AI collaboration, calls these agents AI coworkers. According to its listing, each AI coworker has its own identity, and it operates in the same apps and on the same data as the rest of the team. So in a workspace whose apps include Docs, Mail, Chat, Sheets, CRM and Calendar, the people and the AI coworkers share both the applications and the information inside them.